# Code review: counting minted tokens from the Compliance API

The Python function under review takes activity dictionaries collected from the `data` array of `GET /v1/compliance/activities` and tries to count identity tokens that the Claude Code agent proxy issued for live sessions through the Claude Tag mint broker.

```python
def count_issuances(events):
    return sum(
        1 for e in events
        if e.get("type") == "ccr_agent_proxy_anthropic_oidc_token_minted"
    )
```

**Each broker mint is counted twice.** A single mint through the broker produces two minted events: the broker's own report and the agent proxy's record. Both carry the same `mint_jti`, a bare UUID for the mint attempt. A non-empty `mint_jti` belongs to at most one issued token, and the field is empty when the mint did not go through the broker.

**The kind of record is ignored.** `issuance_path` says which record of the issuance an event is: "broker_report", "direct", "proxy_record" or "unspecified". The last value appears on events published before the field existed.

**Retries inflate the total.** The broker creates `report_id`, a bare UUID, once per report, and delivery retries repeat it. The field exists only on `broker_report` events. Several events sharing it are duplicates of one issuance.

**Test tokens are mixed in.** While an admin registers a custom-gateway audience, a gateway verification test mints tokens with `test_mint` set to "wrong_subject" (the probe the gateway must reject) or "right_subject" (the control it must accept). Live-session tokens leave it empty.

Suggested replacement:

```python
def count_broker_issuances(events):
    return len({
        e["report_id"] for e in events
        if e.get("type") == "ccr_agent_proxy_anthropic_oidc_token_minted"
        and e["issuance_path"] == "broker_report"
        and not e["test_mint"]
    })
```

The new name states the scope: only the broker's reports are counted, by distinct `report_id`.